**When a new `otlpContentCapture` value kicks in**

*Q: Pushed a changed `otlpContentCapture` through our device management tool. Cowork events look the same. Do I just wait?*

Restart Claude Desktop. The `otlpContentCapture` key, the per-device managed setting that lists which content categories Cowork's OpenTelemetry events carry, takes effect when Claude Desktop restarts.

A restart doesn't help with a Cowork session that already runs in the cloud, because a change to the key doesn't reach it. Check versions too: the key requires Claude Desktop 1.15962.0 for a session on the user's computer and 1.22209.3 for a session in the cloud, and earlier versions ignore it.